**Configuring a triage orchestrator in the Claude Agent SDK (Python)**

An agent that sorts expenses between an approving subagent and an escalating subagent brings several `ClaudeAgentOptions` settings together. The `system_prompt` gives the routing rule, `mcp_servers={"expense": policy_server}` registers the MCP server with the policy tool, and `agents={"approver": approver, "escalator": escalator}` names the two `AgentDefinition` subagents. A sample setup also passes `model`, `setting_sources=[]` and `permission_mode="default"`. Delegation itself goes through a tool, so the allowed list includes that tool, `"Agent"`, together with the MCP tool:

```python
allowed_tools=["Agent", "mcp__expense__check_policy"]
```